**Turning a local HTML or Markdown file into a hosted page**

An agent built on the TypeScript Agent SDK can put a local `.html` or `.md` file online as a hosted artifact page, but only in a session that satisfies all the conditions in the artifacts availability table. API-key authentication falls short of those conditions. The tool that publishes is named `Artifact`, and Agent SDK sessions leave it off by default even though its `ArtifactInput` type is exported. A publish needs `file_path`, while `action` can be `"publish"` or absent. The same tool also lists the user's published artifacts.

```json
{ "file_path": "notes.md" }
```